**Q: Hi, I'm new to the Compliance API. One of our admins hooked up a GitHub Enterprise server last week and I'd like to see which server it was. Does the event say, or do I only get an ID?**

It can say more than the ID. Look in `GET /v1/compliance/activities` for the activity of type `ghe_configuration_created`, a `GheConfigurationCreated` object that records an admin creating a GitHub Enterprise (GHE) configuration. Along with `ghe_configuration_id`, it can carry three descriptive fields. `hostname` is the hostname of the GitHub Enterprise instance, which answers your question. `display_name` is the name given to the configuration. `port` is a number holding a custom port, if the configuration isn't on the HTTPS default. Those three fields are optional and can be null, so handle their absence in your code.